Marcus, a volunteer football coach, asked Claude to tidy his Google inbox, and several old messages went to Trash with no prompt. He is puzzled, since the Gmail connector's tools that make changes are still set to **Needs approval**.

His conversation was in the **Auto** permission mode, which new conversations can start in. In **Auto**, Claude can use a **Needs approval** tool without asking unless an automated check flags the action as risky. That check can miss risky actions, so it doesn't equal reviewing each change personally. Selecting **Skip all approvals** in Cowork removes the check too.

To be asked before each change, Marcus sets **Permission mode** in the message box to **Manual**, which can also read **Manually approve**, before he makes the request. In Claude for iOS and Android, he selects **+** to find it.